**Q: New to on-demand runners. Sessions just sit in the queue. What do I check first?**

Start with the orchestrator, the process that polls Anthropic for spawn requests and runs your `spawn-runner` hook in a Claude Code self-hosted environment (public beta, Team and Enterprise plans). The body of its `/healthz` response contains queue counts. Next, go to the **Cloud environments** admin page at https://claude.ai/admin-settings/cloud-environments and open your environment's **Activity** tab. Expanding a failed session there reveals its spawn error, and selecting **Retry** re-requests the spawn. **Retry** on a blocked session is an action for an Owner.